**Saved a skill called territory-review in Claude. How do I run it, and can I just wait until next quarter to try?**

A skill is a saved set of instructions for one task, and you run it by typing a slash and its name in a chat in your project:

```text
/territory-review
```

Test it once rather than waiting. Open a new chat in the project, type `/territory-review`, name the same quarter you already built a deck for, and compare the two decks. Using the same quarter gives you a known result to measure the skill's deck against. When next quarter arrives, type `/territory-review` in the project again and name the new quarter.